**I'd rather fail than have Claude shrink my image. Is there a switch?**

Yes. Add the optional `transformations` field to the image content block in your Messages request:

```json
{
  "type": "image",
  "source": { "type": "base64", "media_type": "image/png", "data": "..." },
  "transformations": { "oversized_image": "error" }
}
```

If that image is too large for the model and would be resized, the Claude API rejects the request with a 400 `invalid_request_error` that names the image's dimensions and the largest dimensions that fit. Rescale to that target and resend.

The setting belongs to each image block, and unmarked images keep the default, `"downsize"`. It never lets an image past the hard request limits, and padding still happens as usual. The PDF `document` block does not accept the field.